**I'm new to the Claude Security plugin and I've been reading the skill that its GitHub Action runs. I assumed the helper scripts live at the top of the plugin and that the report spec lives over in the `claude-security` skill's folder, not in `ci-review`. Have I got that right?**

Yes, on both counts. In the `ci-review` skill, the name SCRIPTS stands for the helper scripts directory, which is `${CLAUDE_PLUGIN_ROOT}/scripts`, directly under the plugin root. The name REPORT SPEC points into the `specs` folder of the `claude-security` skill:

```
${CLAUDE_PLUGIN_ROOT}/skills/claude-security/specs/report-spec.md
```

The `ci-review` skill labels that link "the report's Coverage section", which is the part of the report it references the spec for. Both paths are substituted when the skill is invoked, and the skill says to use them verbatim.